The Cucumber Studio MCP server, a Model Context Protocol server in the Claude plugin marketplace, offers six tools for test execution data. Test runs and executions are handled by `cucumberstudio_list_test_runs`, `cucumberstudio_get_test_run` and `cucumberstudio_get_test_executions`. Builds have `cucumberstudio_list_builds` and `cucumberstudio_get_build`, while execution environments have `cucumberstudio_list_execution_environments`.